A warehouse-inventory chatbot calls Claude through Microsoft Foundry, and every request already appears in the operations team's traces. Its developer now plans an agent that reconciles stock counts in Managed Agents sessions and assumes the monitoring will carry over on the same platform.

That assumption needs checking. On Microsoft Foundry, OpenTelemetry tracing in the Anthropic SDK is listed as available only for the Messages API, with all models. The same holds for Amazon Bedrock, Amazon Bedrock (bedrock-runtime), and Claude Models on Google Cloud (Google managed). Managed Agents is not listed for any of these four.

The chatbot's Messages API calls can keep producing spans, the per-request records that the SDK emits, on Foundry. For the reconciliation agent, the developer should plan on a platform where SDK tracing lists Managed Agents as available: the Claude API, Claude Platform on AWS, or Claude Models on Google Cloud (Anthropic managed).